`registration_pending` is an `error_code` that the Claude Enterprise Plugins API sends with status `503`. It describes an upload that partly finished: the files were stored, but the plugin's skills could not yet be made available to the organization's members. The code appears in `error.details.error_code`, which distinguishes this case from other `503` responses, so a client knows that the files reached storage.